Sending an administrator's credential to fetch claude.ai chats, files, projects or attachments from the Compliance API ends in 403 Forbidden when that credential is an Admin API key (`sk-ant-admin01-...`). The fix is a different kind of key. Retrieval depends on the scope `read:compliance_user_data`, deletion also depends on `delete:compliance_user_data`, and both are granted to just one key type. A Claude Enterprise organization provisions that key in claude.ai; it begins with `sk-ant-api01-` and is called a Compliance Access Key.